A plugin marketplace for Claude is a Git repository that contains plugins. To add one, open the plugins page in claude.ai or the Claude desktop app, select Add > Add marketplace, and enter a repository URL such as `https://github.com/your-org/your-plugins`. For GitHub, the `owner/repo` shorthand also works. The marketplace's plugins then appear alongside the others on the page. Anthropic's directory checks (automated validation and a security scan) don't cover plugins added from a marketplace URL, so add only marketplaces you trust.